**Keeping Claude working toward a condition without hook configuration**

Suppose you want Claude Code to continue until some condition is met instead of ending after its first response. One route is to configure a `Stop` hook, the hook that runs once the main agent finishes responding. Writing that configuration is optional, because Claude Code ships with a shortcut for a prompt-based Stop hook (one handled by an LLM prompt) that is scoped to the session. That shortcut is the `/goal` command.